If an outage of your key management service, or another cause, keeps Anthropic from reaching your customer-managed encryption key (CMEK), failing Claude Messages API requests get a 503 error, and you can retry them. The code on that error is `cmek_key_unreachable`. A disabled key is reported differently, as a 400 error with the code `cmek_key_disabled`.